**What a message thread leaves unchanged**

Message threads, a beta feature of the Claude Messages API in which the server briefly holds a conversation, change what a request has to upload. Pricing is unaffected, and so are rate limits. A thread also performs no prompt caching for you. Cache breakpoints remain the developer's choice, just as in requests without a thread, although some prompt caching limits are different when a thread is in use.